Next sprint, an email-newsletter sender swaps out its job queue, and the edit reaches about ninety files. The developer's lead agent normally spawns three reviewer helpers per change, which cannot cover that much code.

Claude Managed Agents (beta) offers dynamic workflows for this case: a workflow run handles work with many pieces better than a roster of spawned subagents does. The lead's `system` prompt states when to switch, and the reviewer is listed in `workflows.predefined_agents` so that a run can give files to it. In the Python SDK, the lead's `client.beta.agents.create` call includes:

```python
system="Make the change yourself, then send the changed paths and invariants to three Concurrency reviewers. When the change touches more files than three reviewers can cover, start a workflow run that gives each file to a Concurrency reviewer instead.",
multiagent={"type": "multiagent_20261001",
            "subagents": {"type": "enabled", "predefined_agents": [reviewer.id, {"type": "self"}],
                          "inline_agents": {"type": "disabled"}},
            "workflows": {"type": "enabled", "predefined_agents": [reviewer.id],
                          "inline_agents": {"type": "disabled"}}},
```

The prompt keeps the three reviewer threads for ordinary changes and reserves the file-by-file run for large ones.